**Reply to a Help Request: "Which Model for My Ticket Router?"**

*Question: My service sorts incoming tickets into queues through the Claude API. It was written for Claude Haiku 3.5. I want something quick and inexpensive. What ID do I use?*

Use `claude-haiku-5-5`, which is Claude Haiku 5.5. A request for a "fast" or "cheap" Claude model maps to that ID, and it suits high-volume work such as classification and routing. You would reach the same ID by asking for "haiku", "haiku 5.5", the "newest haiku" or the "latest haiku".

Your current model cannot stay. Claude Haiku 3.5 is retired on the Claude API, and so is Claude Haiku 3. The suggested model in place of either is `claude-haiku-5-5`.

You may also come across `claude-haiku-4-5`. That ID belongs to Claude Haiku 4.5, the previous generation, which is still served with a 200K context window and 64K max output. It is the answer when someone asks for "haiku 4.5" specifically. IDs for other 4.x versions follow their names in the same way: Claude Sonnet 4.6 is `claude-sonnet-4-6`, and Claude Opus 4.6, 4.7 and 4.8 are `claude-opus-4-6`, `claude-opus-4-7` and `claude-opus-4-8`.

Check your request code before switching, because Claude Haiku 5.5 returns a 400 for assistant prefill and for `budget_tokens`. It also rejects non-default sampling parameters, and on API version `2026-10-21` it rejects any value for them.

If speed and cost stop being the priority, other traits point elsewhere. A "balanced" model is `claude-sonnet-5-6`, and the "most capable model" or "most powerful" one is `claude-fable-5-2`.